Grading the narration that a museum audio-guide app writes with Claude takes about ninety minutes, and its developer has been staring at a frozen chat for all of them. Her first idea was to hand the run to a helper agent so that the main session could keep talking.

The `/claude-api hillclimb` flow, which improves a Claude app round by round against a fixed eval, handles this without a helper. Each round launches the eval command itself as one `Bash` call with `run_in_background: true`, plus a `timeout` that covers the run. It is not wrapped in an `Agent` subagent. An eval can take minutes to hours, and a background launch leaves the conversation open for her questions. A completion notification arrives when the runner exits. One exception applies: a one-shot headless `-p` run must run the eval in the foreground.